Uninstalling or resetting Claude Desktop's MSIX package on Windows can delete data kept inside the package, so neither the admin nor the user should do it to repair SSH sign-in. The safe remedy is an update or the deployment of a newer version. When nothing newer exists, the next step is to contact the organization's Anthropic representative. This warning overrides any advice to reinstall printed on the SSH remote session card "Claude's SSH sign-in helper isn't working on this computer".